The file `04-protocol-operations.md` is the Step 4 reference of the clinical-trial-protocol skill in Anthropic's `anthropics/life-sciences` GitHub repository. Among its instructions, it tells Claude to draft three consecutive parts of a clinical study protocol, each with a target length. Section 10.7, Clinical Monitoring, runs about 40 lines. Section 10.8, Quality Assurance and Quality Control, also runs about 40 lines. Section 10.9, Data Handling and Record Keeping, is the longest of the three at about 60 lines.